A paralegal proofreading a draft memo on the EU AI Act sees exact article numbers and annex references throughout and wonders whether such precise citations can be trusted as written.

According to the reg-gap-analysis skill in the AI Governance plugin of Anthropic's claude-for-legal repository, they are the ones needing the most care. Pinpoint citations, meaning specific article numbers, annex references, subsection letters, paragraph numbers and standard-clause references, carry the highest fabrication risk and should always be verified against a primary source. When such a citation comes from model knowledge, Claude tags it `[verify-pinpoint]`.

The skill singles out the EU AI Act because its article numbers shifted during consolidation. Every pinpoint cite to the Act should therefore be verified against the Official Journal text before anyone relies on it.